**`Remove-Item` on `$HOME` blocked in Claude Code**

A `Remove-Item` command aimed at `$env:USERPROFILE`, at `$HOME`, or at a variable that names a system folder was blocked on Windows starting with Claude Code 2.1.359. That release came out on January 5, 2027. The safeguard responsible is the PowerShell delete check, which the update extended to these additional targets.